`POST /rest/api/v1/feedback` is an endpoint of the Glean Client REST API, one of three used by the enterprise-search skill in Anthropic's claude-tag-plugins repository. It reports user or agent actions on search results so that the ranker can learn. Two fields are required. `event` is a string such as `UPVOTE`, `DOWNVOTE`, `CLICK`, `VIEW`, `DISMISS` or `SEEN`, and `trackingTokens` is an array of the per-result tokens that come back with search results.

```json
{"event": "UPVOTE", "trackingTokens": ["token-from-search-result"]}
```